Every Monday a legal operations manager sends the same overdue reminders to a dozen policy owners. He asks whether, since he approved them last week, they could simply go out on schedule from now on.

The gap-surfacer skill in the regulatory-legal plugin of Anthropic's claude-for-legal repository says no. Before any Slack message, whether an assignment notice, overdue reminder, bulk notification or status report, the skill tells Claude to show the user exactly what will be sent and to whom, in the form "I'm about to send this to [N] people: [preview]." Claude must then wait for an explicit yes. The rule has no exceptions: "Not on a cadence. Not in a batch. Not because it was sent yesterday." So the manager reviews the preview and confirms again each Monday.